**Q: BotFather sent me something with a number, a colon and a long jumble of letters. I think I'm supposed to paste all of it, number included. Correct?**

Correct. A Telegram bot token from BotFather, the Telegram account where you create bots, has the form `123456789:AAH...`. It consists of a numeric prefix, a colon and then a long string, and together those make up the token.

That format is what the `/telegram:configure` skill describes. The skill belongs to the Telegram plugin in Anthropic's claude-plugins-official repository, and the plugin's README likewise says to copy the token including the leading number and colon. In Claude Code, pass it as the argument:

```
/telegram:configure 123456789:AAHfiqksKZ8...
```